Forty stoppages of six minutes each vanish from view when set beside a single eight-hour outage. The example shows why chronic small failures are the ones lost when assets are sorted only one way: any lone ranking conceals the problem it was not sorted by. This warning belongs to the Claude for Manufacturing plugin, where it appears in bad actor mode, the batch mode of the breakdown-diagnosis skill that ranks assets by downtime minutes and by failure frequency.